**`updated_at` tracks transcripts only**

`updated_at` in the Claude Compliance API's remote session list (Claude Enterprise) holds the time of a session's most recent transcript activity. It is not a general last-modified stamp. A new `status` leaves it alone, and so does a deletion, while tag edits can slip past a poll built on it. Rarely, the activity time itself is written late or never, and an `order_by=updated_at` poll skips that activity without raising an error. An occasional listing of all sessions in the default order complements the poll. Transcript retrieval doesn't rely on this timestamp.